**Q: I don't want to wait for Claude Code's automatic cleanup. Is there a command that clears a developer's local history now, and what does it remove?**

Use `claude purge`, which needs Claude Code v2.1.288 or later. It removes most of a developer's local session data ahead of the retention sweep, the cleanup governed by `cleanupPeriodDays`. It deletes:

* Transcripts and auto memory in `~/.claude/projects/`
* Entries in the `tasks/`, `debug/`, and `file-history/` folders in `~/.claude/`
* Prompt history in `~/.claude/history.jsonl`
* Project entries in `~/.claude.json`

"Most" is not "all." Background session folders in `~/.claude/jobs/`, the Claude Desktop data folder, Cowork data, and paths such as `~/.claude/paste-cache/` are left in place and can contain session content.